Task 4 of the initiating-coverage skill (`anthropics/financial-services`) gives its 25 required charts the numbers 01-18 and 28-34. Charts 01-18 cover stock price, revenue, company overview, milestones, organizational structure, products, customers, margins, free cash flow, operating metrics, scenarios, market size and competition. Charts 28-34 are the DCF sensitivity heatmap, DCF waterfall, trading comps scatter, peer multiples comparison, valuation football field, price target scenarios and historical valuation multiples. Numbers 19-27 and 35 are reserved for the 10 optional charts.